**`mcp_oauth` credentials and automatic refresh**

`mcp_oauth` is one of the two MCP credential types that a Claude Managed Agents vault can store, the other being `static_bearer`. A vault holds credentials that Anthropic manages for the developer, and MCP stands for Model Context Protocol. Tokens in an `mcp_oauth` credential are refreshed automatically, using the standard OAuth 2.0 `refresh_token` grant. The credential is keyed by `mcp_server_url` and injected when the agent connects to that server.